**Prerequisites of the Sentry triage quickstart**

The Sentry triage quickstart for Claude Managed Agents (`managed-agents/sentry` in anthropics/claude-quickstarts) lists these requirements:

- Claude Code
- uv
- the `ant` CLI, version 2.0 or later, and `jq`
- Anthropic auth, either by running `ant auth login` once or by setting `ANTHROPIC_API_KEY` in `.env`
- a Sentry account with access to the organization and project to triage

The `ant` CLI installs with this command:

```bash
brew install anthropics/tap/ant
```